**I've built an MCP server. Am I right that it's the same technology as a Claude connector, and how would I get it listed?**

You are right about the technology: Claude connectors are built on the Model Context Protocol (MCP). To get listed, you submit your MCP server to Claude's directory, and since Anthropic's announcement of June 8, 2026, developers can make that submission directly in Claude. The same announcement introduced an observability dashboard, in public beta, for connectors published in the directory. Once a connector is published, its owners can use that dashboard to see how it performs across Claude products, provided they have the required role on a Team or Enterprise plan.